# SCIM and role-based capabilities in Claude Enterprise

SCIM directory sync links an identity provider (IdP), such as Okta or Entra ID, to a Claude Enterprise organization. It connects to role-based capabilities through two mechanisms that work together.

The first, IdP group-to-role mapping, determines which built-in role a member receives when provisioned. It is configured in the role mappings table at Organization settings > Organization and access. When an IdP group is mapped to "Custom," the access of its new members is automatically governed by custom role capabilities. An organization that hasn't already enabled group mappings should not enable them during role setup, since members not yet assigned to mapped groups can lose access.

The second, group sync, brings IdP groups into Claude. An admin opens Organization settings > Groups and clicks "Check for updates" in the SCIM sync section. The prompt offers Groups, Members, or Both, and the right choice is Groups only, because syncing Members can affect provisioning and member access. The imported groups are listed as SCIM-sourced groups and are assigned to custom roles just as manually created groups are. The IdP should push only the groups intended for role-based access control (RBAC) or spend limits, as syncing every IdP group can slow page loads in the Groups section. Organizations using Invite only or JIT provisioning can't use SCIM-synced groups for RBAC and must create groups manually.

The two mechanisms depend on each other because custom role permissions reach only members whose role is "Custom." A SCIM group mapped to User and also assigned to a custom role leaves its members with User permissions, and the custom role has no effect.